**Q: Every read of encrypted data needs a decrypt call, so my KMS log must catch each time Anthropic staff open a Claude message. What am I missing?**

You're missing key caching. With customer-managed encryption keys (CMEK), keys are cached for short periods during operation, so a single human read by Anthropic personnel does not necessarily produce its own decryption entry in your cloud KMS audit log (CloudTrail, Cloud Audit Logs, or Azure Monitor). A view can occur with no distinct KMS line to match it.

For individual accesses, rely on the Access Transparency feed: `anthropic_access` events in the Compliance API Activity Feed record each human view of covered content. Keep the KMS log for what it does well, which is independently confirming key usage patterns.